A new hire at a bakery ordering service is trimming the request code and wants to remove a line that looks like a leftover version stamp. It sits in the client for an agent that divides menu updates for many shops among other agents:

```
managed-agents-2026-04-01
```

The line should stay, because the value is a beta header. On Claude Platform, beta headers let developers access experimental features and new model capabilities before those become part of the standard API.

This one is the header for Claude Managed Agents. The bakery's agent relies on dynamic workflows, the Managed Agents feature in which an agent writes a program that runs many agents and combines their results. Dynamic workflows are in beta on every model, and `managed-agents-2026-04-01` is the header they require.